**I exported a valid `GH_TOKEN` in the Claude Code session, yet `gh` still has no access to GitHub behind our Agent Proxy. Is the token bad?**

The token's validity isn't the deciding factor here. On requests to github.com and its subdomains, the self-hosted Agent Proxy (public beta) strips the `Authorization` header that the session sent, so a `GH_TOKEN` environment variable in the session gives `gh` no access.

On runners without Anthropic-managed git, save a Bearer credential for `api.github.com`, using a GitHub token without admin rights, in a bundle that applies to those sessions. With the GitHub CLI installed in the runner image, `gh api` can then use it, and `GH_TOKEN` only needs a placeholder such as `unused`. The `gh pr` commands still fail, since the proxy doesn't carry GraphQL.